An accountant inherits an automated process that matches bank lines to ledger entries. It was built in Alteryx, it has stopped working, and the person who made it has moved to another team. She has the `.yxmd` file and needs it examined, fixed and run again.

The `alteryx-designer` skill in the Alteryx plugin for Claude is listed for this work. It inspects, builds, edits, runs, repairs and validates Alteryx workflows, macros and analytic apps, including `.yxmd`, `.yxmc` and `.yxwz` artifacts. Data preparation and reconciliation are among its listed uses, and matching bank lines to a ledger is a reconciliation task. Her file type is one of the three named, so she can ask Claude, with the plugin added, to inspect the workflow, repair it, run it and validate it.